**Two origins of examples in "Deploying Claude across your organization: How Anthropic uses Cowork"**

The title of this Anthropic guide mentions only Anthropic's use of Claude Cowork, but the examples inside it come from two groups. One group sits inside the company, and the other is made up of customers.

| | Inside Anthropic | Outside Anthropic |
|---|---|---|
| Who supplies the examples | Anthropic's own teams | Customers running Claude Cowork in production |
| How the guide identifies them | By team | By company name |
| Names given | Finance, legal, sales, and product | Thomson Reuters, Zapier, and Jamf |

The two columns are labeled differently. Anthropic's examples are identified by the kind of work that a team does, which gives four teams within one company. The customer examples are identified by organization. According to the guide, customers with Claude Cowork in production include Thomson Reuters, Zapier, and Jamf. The word "including" introduces those three names in the guide, so they are not presented as a complete list.

This split agrees with the way Anthropic summarizes the document. The summary calls it "A practical guide for deploying Claude Cowork across your business, with use cases, timelines, and lessons from Anthropic and other organizations." The finance, legal, sales, and product teams correspond to the Anthropic side of that sentence, and the customers correspond to the other organizations.